**Q: A colleague told me Anthropic guarantees that privilege survives if we use Claude on a business plan. Can I repeat that to the partners?**

Don't present it as a guarantee. Anthropic's stated position is a belief: lawyers can configure Claude's commercial offerings in a way that maintains privilege and confidentiality. That depends on the right configuration and the right practices, and Anthropic says explicitly that its view is not legal advice. Whether a particular configuration meets your firm's confidentiality, privilege or regulatory obligations is a question for your own counsel. The partners should also know that the law is moving quickly. As of June 2026, none of the decisions Anthropic discussed were appellate decisions, and courts in other jurisdictions may see the matter differently.